**Looking for the URL-media toggle on Microsoft Foundry**

*A colleague on the Claude API has a switch that stops Claude from loading linked images. We use Foundry and I can't find ours. Am I missing a menu?*

You aren't. **Allow images and PDFs by URL** exists on three platforms only: the Claude API, Claude Platform on AWS, and Claude Models on Google Cloud (Anthropic managed). Microsoft Foundry isn't among them.

Where it is offered, the switch sits on the **Capabilities** page of the Claude Console, at https://platform.claude.com/settings/capabilities. It starts out on, and an organization admin is the person who can turn it off. Your colleague should allow as much as an hour for a change to apply.